**Q: Bootstrap Mode in data-context-extractor: four phases, correct?**

Correct. Bootstrap Mode is how the data-context-extractor skill, in the Data Analyst plugin of Anthropic's knowledge-work-plugins repository, creates a new company-specific data analysis skill. Its phases run in this order:

1. **Database Connection & Discovery**, where Claude identifies the warehouse and explores its schema.
2. **Core Questions**, where Claude asks the analyst about entities, identifiers, metrics, filters and common mistakes.
3. **Generate the Skill**, where the SKILL.md file and reference files are written.
4. **Package and Deliver**, where the files are zipped and presented with a summary of what was captured.